The async tools model check in Claude Managed Agents (beta) runs when you create a session with async tools. It examines the agent's model after any configuration overrides are applied. It also examines the model of each predefined agent that the agent lists, including one that the session never starts. The advisor's model is not checked. An unsupported model produces a 400 with code `async_tools_unsupported` and a message containing `does not support async tools`.